An engineering lead asks whether Claude could approve and land a change by itself while a developer is in a meeting. The question concerns a Claude Code watch, Claude's ongoing work on a pull request after `/ship`'s review or after `/steward`.

When Claude acts without a message from the developer, Claude Code blocks Claude's direct `gh` and `git` commands that merge the pull request, approve it, turn on auto-merge, or force-push.

That block is not a guarantee against a merge. The watch uses the developer's code host sign-ins, so it could still merge a pull request that the repository's branch rules let that developer merge without another person's approval. A setting in the session, such as a permission rule or a hook, can also let commands past the limits. The lead should check branch rules and session settings before anyone leaves a watch alone.